A property manager's small team reads through new leases every month, checking the same clauses each time, and she wonders whether Claude can help make that routine reusable. Kolena, a connector listed in the Claude marketplace at claude.com/marketplace/plugins/kolena-connector, is aimed at this kind of repeated work. Its tagline is "Codify document workflows. Run them on everything. Act on what they find."

The listing says the connector lets a team turn the document review it repeats into a Kolena Agent, from inside Claude. An Agent here is a document workflow, with its rules, that Kolena applies to documents arriving later. To get started, she would open the Kolena listing and use its "Add to Claude" link, which opens in a new tab.